**Server certificate of the MCP tunnel proxy: chain and extension rules**

The server certificate is presented by the proxy during inner TLS in MCP tunnels on Claude Platform (research preview). When issued through your own PKI, it must:

- be signed directly by a registered certificate authority (CA), with no intermediates;
- carry an `AuthorityKeyIdentifier` that matches the CA's `SubjectKeyIdentifier`;
- list `serverAuth` in `ExtendedKeyUsage`, if that extension is present;
- be within its validity period;
- use RSA 2048-bit or larger, or ECDSA P-256 or larger, with a SHA-256 or stronger signature.

A matching Subject Alternative Name is required too.